# Planning note: what each EFS action depends on

Several actions involved in offering Enterprise Frontier Safeguards (EFS) to customers fail for a predictable reason: something else must be true first, or must change at the same moment. This note lists those dependencies so that a rollout on Claude Platform can be ordered around them.

| Action | Depends on | Symptom when unmet |
| --- | --- | --- |
| Turn on EFS, or turn off Anthropic Human Review | The Compliance API turned on, and a workspace other than the Default Workspace | Anthropic refuses the change |
| Attach a bucket or key | Human Review no longer on | Anthropic refuses the change |
| See **Encryption keys** in the Claude Console | The Organization Admin role, and **Organization** selected on the **Data retention** page | The control is missing |
| Download the eligibility list | Approval to offer EFS, accepted EFS terms, and a credential that isn't from your internal organization | A 404 on the newest list version, or an empty `data` list |

**Combine the storage change.** Use the Admin API to attach the bucket and turn off Human Review in one request that sets both storage fields.

**Allow a day for Encryption keys.** If the control is still missing a day after you got access to EFS, ask your Anthropic account team or contact support.

**Treat approval and terms as separate items.** The list download needs both. If the 404 remains after these checks, or the list is empty, ask the account team. The download row doesn't apply when your customers apply to Anthropic directly, because you don't get the list in that arrangement.